**Finding out why an External Storage delete failed**

The HTTP status alone doesn't identify the cause of a failed External Storage deletion in the Claude API, since three of the endpoint's specific errors share status 400. A client that handles failures of the beta Delete External Storage endpoint should allow for the Claude API's general HTTP errors as well as the endpoint-specific ones. To tell the specific ones apart, such as `external_storage_in_use`, it reads `error.details.error_code` in the response body.